**Q: I'm fairly new to administering Claude Desktop on third-party (3P), and I'd rather not hand-edit a tool list. Is there a button somewhere that turns off memory for all our users?**

Yes. Find the **Memory** switch under **Capabilities** and turn it off. Doing so adds the `mcp__memory` entry to the `disabledBuiltinTools` configuration key for you, which is the same entry that you would otherwise type in yourself.

The switch appears in two places. One is the Enterprise Admin Console. The other is the in-app configuration window, which has it in Claude Desktop 20.3155.0 or later. Whichever you use, the entry itself takes effect only on devices that run Claude Desktop 19.9903.0 or later, and earlier versions leave memory on.